Priya's animated backdrop pulsed rapidly for a moment in the Claude Desktop app's Code tab, then froze to a still picture. She edited her Claude Code mod and tried again right away, but nothing moved.

The app can stop a shader, the GPU code that animates a mod's backdrop, for flashing or for running too slowly. After it stops a shader from any mod, it starts no shader for up to five minutes, so an immediate retry can still show only the `Svg`.

For a flashing effect, Priya keeps large changes in brightness or color under three a second. For a slow one, she simplifies the shader. Either way, she then waits five minutes and starts a new session. Shader backdrops require Claude Code v2.1.326 or later in the Code tab.